**MCP tool has no description**

*One of the tools on my MCP server comes back with no description. Can I leave the field blank when I declare it as a custom tool in Claude Managed Agents?*

You can't. For a custom tool in Claude Managed Agents (beta), `description` is mandatory and an empty string doesn't count. Tools wrapped from an MCP server follow the same rule. A simple fallback in Python substitutes the tool's name when the server provides nothing:

```python
from typing import Any, cast
from anthropic.types.beta import BetaManagedAgentsCustomToolParams
from mcp import types

def to_custom_tool(tool: types.Tool) -> BetaManagedAgentsCustomToolParams:
    return {
        "type": "custom",
        "name": tool.name,
        "description": tool.description or tool.name,
        "input_schema": cast(Any, tool.inputSchema),
    }
```

The `or tool.name` expression handles both a missing and an empty description.